**Decision guide: does NumbersGame MCP fit the work?**

These questions help a bookkeeper judge NumbersGame MCP, an entry in the Claude marketplace on claude.com, against a practice's needs.

**Which accounting system holds the books?** NumbersGame MCP names two: QuickBooks Online and Xero. From Claude, a user can query and update either one, with invoices, bills, reports and reconciliations as the headline areas.

**Is there more than one client, or more than one person?** The product is aimed at bookkeepers and accounting firms. One login can hold several client companies, each invited team member can be given access to only the companies that person works on, and all tool calls (the operations Claude performs through the product) are logged.

**Does the work involve bank transactions or large batches?** The listed tools include `book_bank_transaction`, `bulk_book_bank_transactions` and `approve_bank_transactions` for bank activity. For other batch work there are `bulk_create_transactions` and `bulk_assign_classification`. A tool named `complete_report_run` is listed too.

**What new records will be needed?** For day-to-day entries, the tools include `create_invoice`, `create_estimate`, `create_credit_memo`, `create_payment`, `create_deposit`, `create_bill`, `create_bill_payment`, `create_purchase` and `create_journal_entry`. For setting up the books, they include `create_account`, `create_class`, `create_department`, `create_item`, `create_customer` and `create_employee`.

**What happens if a client's books cannot support a request?** A company's ledger or its subscription tier may be unable to answer. The NumbersGame MCP listing, which does not specify a Claude model version for this claim, says that Claude states the limit plainly in such cases instead of guessing.